**`text` blocks versus `thinking` blocks for updates**

`text` blocks are where Claude Opus 5.6 delivers its plan and most of its short progress updates in a Claude API response. Length changes the channel: an update that runs beyond a sentence or two comes as a progress-update `thinking` block instead. Those `thinking` blocks are empty by default, so an interface sees the plan and most brief notes but gets no content for the longer updates unless it changes the display setting.